If a settings or skill edit in Claude Code seems not to load and no message explains why, the debug log is the place to look, because a blocked reload leaves only a line there. That is how a block from a `ConfigChange` hook behaves: nothing is surfaced to the user or to Claude, whether the hook supplied a `reason` in JSON or wrote to stderr and exited with code 2. Adding `systemMessage` or `continue` to the output doesn't help, since Claude Code throws both away for this event.